`/memory` lets you browse and open auto memory files from inside a Claude Code session. Auto memory is the collection of notes Claude writes for itself across sessions. On your machine those notes are plain markdown, so you're free to edit or delete them at any time. If the command lists an option called **View memories**, selecting it lets you see saved memories or delete them.